**Q: Strange one. My Claude Code mod's `session.start` hook registers a slash command and then does more setup. In my test I fire `session.start` and nothing fails there, yet the setup after the registration never happens. Is the kit swallowing something?**

A: Check whether a stub (a hook that answers in Claude Code's place) handles your hook's `$.command.register` call. Without one, under `claude plugin test` the call rejects with `no implementation for command.register`, and the test kit skips your hook, so nothing after the call runs. The test doesn't fail at that point. The skipped hook is listed under `the engine reported:` only if a later check fails. Add this stub before the test's first call on `$`:

```typescript
on('command.register', () => ({ value: undefined }))
```